After listing two workspaces in her key policy, the developer of a birdsong identification app assumes the rest of her AWS account is shut out completely. She used Anthropic's sample policy for customer-managed encryption keys (CMEK) on Claude Platform on AWS.

The compartment IDs she listed govern encryption and decryption. They don't touch `kms:DescribeKey`, because the statement allowing it has just the `ArnLike` condition, which matches all workspaces in the account.

To cover every call, she replaces the `aws:SourceArn` value in both service principal statements, `AllowClaudePlatformOnAWSCrypto` and `AllowClaudePlatformOnAWSDescribe`, with a JSON array of full workspace ARNs:

```json
"aws:SourceArn": [
  "arn:aws:aws-external-anthropic:<REGION>:<AWS_ACCOUNT_ID>:workspace/<FIRST_WORKSPACE_ID>",
  "arn:aws:aws-external-anthropic:<REGION>:<AWS_ACCOUNT_ID>:workspace/<SECOND_WORKSPACE_ID>"
]
```

Each ARN ends in a workspace ID, which starts with `wrkspc_`, and never in a compartment ID. The array has to include each workspace already using the key. Once it is in place, the `StringEquals` entry is optional.